**Claude Managed Agents: server-side system prompts**

Claude Managed Agents stores an agent's system prompt on the server, outside the application's codebase. A prompt that lives in code needs a pull request, a CI run and a deployment to change, and the same steps again to revert. With Managed Agents, each `agents.update` call produces a new immutable version of the agent, and each session chooses which version to use. The running service picks up a prompt change without a rebuild. Because `agents.update` has no built-in approval workflow, a team keeps review by approving the version number that production callers pin in config.